**True or false: five statements about Claude Platform, with explanations**

**1. The top-level `capabilities.code_execution` field in the Models API shows whether a model accepts the code execution tool.**
False. It shows whether code can call the request's other tools. Acceptance of the tool is in `capabilities.server_tools.code_execution`. The `capabilities.server_tools` group, which also covers web search, was added on October 6, 2026.

**2. An application can learn whether a model allows thinking to be turned off without sending a trial request.**
True. Since October 5, 2026, both `GET /v1/models` and `GET /v1/models/{model_id}` have reported `capabilities.thinking.types.disabled`, which says whether the model accepts `thinking: {type: "disabled"}`.

**3. Dreams left research preview when it added new models.**
False. On October 1, 2026, Dreams began supporting Claude Opus 5.5, Claude Fable 5.1, and Claude Sonnet 5.5, and it was still a research preview.

**4. Python SDK 1.10.0 removed `client.beta.organization`.**
False. On September 30, 2026, Admin API methods for areas such as members, invites, workspaces, API keys, and service accounts left beta and became callable under `client.organization`, and the beta path was kept. Version 1.37.0 of the `ant` CLI did the same with `ant organization` and `ant beta:organization`, as did TypeScript SDK 0.130.0, C# SDK 12.52.0, Go SDK 1.77.0, Java SDK 2.67.0, PHP SDK 0.53.0, and Ruby SDK 1.75.0 for their clients.

**5. Outlook sessions were included when Compliance API local session endpoints left beta.**
True. The September 24, 2026 change applied to Claude for Microsoft 365 sessions in Excel, PowerPoint, Word, and Outlook, whose `product_surface` values begin with `office_agents`.